**Q: Auto mode asks and blocks more than it used to. We have custom `autoMode` lists in `managed-settings.json`. Connected?**

**A:** Quite possibly. In third-party (3P) deployments, Claude Desktop v4.16336.0 (2026-11-03) changed how `autoMode` lists in Claude Code's `managed-settings.json` apply in local Code sessions and Cowork tasks. The outcome depends on the list when `"$defaults"` is absent from it. An `allow` list without `"$defaults"` replaces the built-in exceptions. A `soft_deny` or `environment` list without it adds to the built-in rules. Auto mode may ask or block more as a result. Start with your `allow` list: if it lacks `"$defaults"`, it has replaced the built-in exceptions.